List Plugin Installation Settings, in the Plugins API for Claude Enterprise organizations, can be called with curl. The command below lists the installation settings of the organization-owned Plugin whose ID is in `$PLUGIN_ID`. It sets `anthropic-version` to `2026-10-21` and sends the key from `$ANTHROPIC_API_KEY` as a Bearer token in the `Authorization` header.

```bash
curl https://api.anthropic.com/v1/organizations/plugins/$PLUGIN_ID/installation_settings \
    -H 'anthropic-version: 2026-10-21' \
    -H "Authorization: Bearer $ANTHROPIC_API_KEY"
```